A trip-planning bot crashes on a traveler's second question. Its Python code assumes that the first item in every reply is the model's reasoning, and this time the first item is a request to look up a train.

Such a reply is valid on the Claude API. With adaptive thinking, set as `thinking={"type": "adaptive", "display": "summarized"}`, a response in a tool loop may contain no thinking block. The first response of a follow-up turn, for example, can go directly to a `tool_use` block, which is a tool call. The fix is to branch on each block's type and ignore its position:

```python
for block in response.content:
    match block.type:
        case "thinking" if block.thinking:
            print(block.thinking)
        case "tool_use":
            print(block.input)
        case "text":
            print(block.text)
messages.append({"role": "assistant", "content": response.content})
```

Appending the whole response works whether or not thinking is present, so the missing block needs no special branch.